**Newbie worry: some tool calls through our Claude Enterprise MCP tunnel failed in the minutes after we revoked a leaked connect token. Could whoever copied it have been reading our traffic?**

Not with the token alone. Someone who holds only the connect token can take requests meant for your MCP servers, and those requests can fail, but that person can't read them.

This remains possible after the revoke until the token's open connections end: within about 5 minutes or, during an outage of Anthropic's token check, within 1 hour. Your own clusters or hosts that used the revoked token also disconnect until they get a new one.

The limit on reading assumes that only the token leaked. If stored keys, a host or an Owner's account could also be exposed, check whether to respond to a compromise.